**Waiting doesn't update a claude.ai plugin marketplace**

No timer refreshes an organization's plugin marketplace on claude.ai, so an update won't arrive overnight just because time has passed. For Team or Enterprise organizations that added their plugin repository in organization settings, a sync happens only in response to one of two events. To have each push to the default branch start a sync, turn on **Sync automatically**. To sync by hand, an Owner of the organization selects **Re-sync**.